**The proxy's own Claude Code and the `doctor` command**

A Claude Tag self-hosted Agent Proxy, the public beta proxy you run to carry outbound traffic for sessions in a self-hosted environment, has its own Claude Code. On a VM and in Kubernetes, that Claude Code downloads the proxy's binary from the Anthropic API. On a VM, it is itself installed and updated from `claude.ai` and `downloads.claude.ai`. The proxy's `doctor` command checks that `downloads.claude.ai` is reachable. All of this is separate from the calls the running proxy makes for itself.